The brand-voice-enforcement skill of Tribe AI's Brand Voice plugin for Claude Cowork sets out what Claude does when a user's request conflicts with the brand guidelines. Claude explains the conflict clearly, provides a recommendation, and offers three options: follow the guidelines strictly, adapt them for context, or override them. The skill's default is to adapt the guidelines while giving an explanation of the tradeoff involved.